**Survey deleted: how many answers went with it?**

*An admin removed one of our old Claude in-app surveys. Is there any trace of that, and can I see how many responses were lost?*

There is a trace, and it includes the count. Query `GET /v1/compliance/activities` in the Claude Compliance API for `claude_survey_deleted`. This activity means an organization admin permanently deleted a closed in-app survey, and every response collected for it was deleted along with it. Two fields answer your question: `survey_id`, a tagged ID like `"srvy_01HX..."`, identifies the deleted survey, and `response_count` is the number of submitted responses removed with it. The record also carries an `actor` field, as the other survey activities do.